**Timeline: four dated benchmark runs behind Anthropic's Claude cost measurements**

Dates help in reading "Optimizing for cost and intelligence," Anthropic's guide to cost and quality on Claude Platform, because each date identifies an experiment with its own size and conditions.

**August 1 to 2, 2026.** Anthropic ran its effort measurements on WideSearch (Wong et al., 2025), a benchmark of broad web research in which a many-row table is scored for completeness and accuracy. The experiment had 200 problems, and every configuration was run 3 times.

**August 2, 2026.** The GDPval run took place. It used 210 tasks from the released gold set and gave each task one attempt. A Claude model acted as grader, which is why absolute scores from this run may differ from GDPval results published elsewhere.

**August 3 to 4, 2026.** A second, smaller WideSearch experiment supplied the data for the cost-concentration chart. It had 20 problems with 3 runs apiece, and its costs came from per-request billing records. The chart covers 59 of the 60 runs. The remaining run was billed $10.91 USD out of a $432.31 USD total, but it has no cost recorded with its result and was left out.

**September 24, 2026.** Claude Sonnet 5.5 was measured, using a pre-release build of the model. No attempt in these runs was answered by a fallback model. Cache reads, meaning input tokens served from the prompt cache, were priced at the current Claude Sonnet 5.5 rate of $0.10 USD per million tokens instead of the launch rate of $0.20 USD, and that rate was applied to the token counts recorded for each run. Cache-read prices differ by model, so the $0.10 figure describes Claude Sonnet 5.5 specifically.